A university systems administrator receives two requests on the same morning. One department wants to link an outside collection of Claude add-ons, and another has handed over an updated add-on of its own. She prefers to see what is inside both before going further.

The Plugins API, available to eligible Claude Enterprise organizations, covers both checks. For the updated plugin, an admin can download a version's files to review them, so she can read exactly what that version contains. For the outside collection, a Git marketplace, the API lets an admin check the marketplace's contents before connecting it.

The order is what helps her: the marketplace inspection comes ahead of the connection, so she can decide whether to connect based on what she finds.